**Q: If a Claude API call fails mid-conversation, does the Python support chatbot from Anthropic's customer support guide crash? I'm thinking especially of the second call, after a tool runs.**

A failed API call produces an error message string instead. The `generate_message` method wraps `messages.create` in try/except and returns a dictionary on failure:

```python
except Exception as e:
    return {"error": str(e)}
```

The `process_user_input` method, which handles each customer message, checks for that key after the initial call:

```python
if "error" in response_message:
    return f"An error occurred: {response_message['error']}"
```

It repeats the check on `follow_up_response`, the result of the second call made after a tool result is added to the history, so both requests are covered. The try/except surrounds only the API call. An unknown tool name or a response with no text block still raises an exception.